# Decide the Shape of Bulky Content at the Door

Large tool outputs, images and documents share a property under preserved thinking on the Claude API. Once sent, they are part of the conversation that later `thinking` blocks are verified against, so altering them is an edit. The inexpensive moment to choose size and format is before the first request that carries them.

**Tool output.** Bound it on the way in. A harness that goes back and trims or empties an old `tool_result` gets the diagnosis `tool_results_rewritten`, kind `blocks_modified`. Space can still be reclaimed later by server-side context editing, using `clear_tool_uses_20250919` under the beta `context-management-2025-06-27`. Pruning on the client is acceptable in one narrow form: at a declared boundary, computed as a pure function of the growing history.

**Image size and placement.** Downscale at ingestion. Dropping, shrinking or substituting a placeholder for media in earlier turns, as a client media cap does, reports `media_stripped` with kind `blocks_removed` or `blocks_modified`. An image that a tool produced should travel inside that tool's `tool_result`, where server-side context editing can clear it. Reserve `file_id` for bytes that would otherwise drift.

**Source type.** For an image or document fetched from a URL, the check looks at the bytes and ignores the URL string. Rotating a signed link that still serves identical bytes is harmless. A changed block, or bytes unlike the first fetch, yields pattern `image_url_resigned` and kind `media_content_changed`. Content that will be referenced across turns should go out as a `file_id` or base64 in the very first request. Converting it afterward does not help, because moving an earlier block off a `url` source counts as an edit in its own right.